**`<ORGANIZATION_UUID>` and `<USER_PROFILE_ID>` placeholders**

`<ORGANIZATION_UUID>` and `<USER_PROFILE_ID>` stand for the two IDs that tie a customer-held key to the customer's account with a platform under Enterprise Frontier Safeguards (EFS) on Claude Platform. They appear in `customer-key-setup.md`, the key instructions that the platform sends to the customer:

```markdown
- Organization ID: <ORGANIZATION_UUID>
- User profile ID: <USER_PROFILE_ID>
```

Both also appear in the template's AWS key policy block, so replace every occurrence. Before sending the file, the platform also adds where the customer should send the key details.